**Q: Returns have policy rules, so I assumed the single-agent-loop-kit audit would leave the returns agent separate, and maybe account too. Did it?**

No. In the support-desk example of anthropics/single-agent-loop-kit, the audit dated 2026-10-08 gave both returns and account the verdict "fold" with high confidence. Folding means moving a subagent's job into the main agent.

Returns does have a policy, but the audit described it as a fixed procedure plus that policy over three API calls, reading about 2.7k tokens per call (a trace median of 2,674 input tokens). Nothing in it needs its own context. Account was thinner still: two lines of prompt over three API calls, at about 1k tokens per call (a trace median of 1,056).